**Permission policies inside workflow runs**

*I put permission policies on the tools of my Claude Managed Agents agent. Presumably an agent that a dynamic workflow spins up gets a fresh, unrestricted toolset?*

It doesn't. In Managed Agents (beta), an agent defined by the workflow, as opposed to one you listed in `workflows.predefined_agents`, receives the session agent's `tools`, `mcp_servers` and skills, and those tools keep the permission policies you gave them. A policy on a tool applies in the run's thread just as it does for the session agent.

The caveat concerns how much is passed along. Today a workflow-defined agent gets all of the session agent's tools, MCP servers and skills, but the API doesn't promise that it gets the full set, so treat that as current behavior and not as a guarantee.